**Q: A colleague told me the Lens Studio plugin shows just three tools on its Claude marketplace page, one of them for textures. Is that accurate?**

Your colleague has it right. The Claude marketplace listing for the Lens Studio extension names three tools: Set Lens Studio Property, Install Lens Studio Package, and Generate Texture. The last is the texture tool you heard about. The listing's key features describe more than those three names suggest, including building complete Lenses from text descriptions, generating 3D models and face masks with GenAI, debugging a Lens, and querying Lens Studio's knowledge base. The extension is meant for Lenses on Snapchat and Spectacles.